Priya runs the gateway in front of her company's Model Context Protocol (MCP) server. She wants a dashboard that counts tool calls separately from resource reads, and her current script opens every JSON body to find out which kind of request it is.

The MCP Streamable HTTP transport, revision 2026-07-28, makes that parsing unnecessary. The transport mirrors selected JSON-RPC body fields into HTTP headers so that load balancers, gateways and observability tools can inspect requests without reading the body. One of these is `Mcp-Method`, which copies the body's `method` field and is REQUIRED on all requests. A request whose body has `"method": "tools/call"` carries this header:

```http
Mcp-Method: tools/call
```

Priya's dashboard can group traffic by that header, because a compliant 2026-07-28 client sends it on every request to the MCP endpoint.